**How is Vanta using Claude?**

To automate compliance remediation instructions, meaning the guidance that tells a customer how to fix a security issue that Vanta's compliance tests have found. Vanta, which makes a trust management platform, accesses Claude through the Claude Platform. Its customers receive precise, code-based fixes for security issues. Before this, according to Vanta's Claude case study, reaching such a fix required manual research and implementation. The case study says the feature shortens the time between identifying a security and compliance issue and implementing a fix, so customers spend less time on manual research and trial-and-error remediation.